PR Steward, the Claude agent that works on failing checks, merge conflicts, and review feedback on GitHub pull requests, is billed by tokens. The charges go to the organization's usage credits. PR Steward has no spend limit of its own until one is set, and setting one takes an Owner role. The agent is in public beta on Team and Enterprise plans.